**Instructions guide; approvals control**

Telling a Claude agent not to move money is not the same as preventing it. Wherever a tool is able to transfer funds, put a person in front of it to approve calls one by one. Expect possible side effects from the prompt wording as well: routine tasks may be handled differently once it is present, which is why trying it on your real workload is advised. Both cautions come with Anthropic's "Payments, account numbers, and financial records" block, which is guidance for the system prompt and not an enforcement mechanism.